**Skills published to the organization (Claude Team and Enterprise)**

A skill published to the organization is one that a user adds to the organization library in Claude. Any user can publish if the **Publishing** setting is on. Owner approval is required when Publishing is set to "Requires review." Whether a recipient can remove a published skill has no single answer: it depends on how an owner offers the item. The offering choices under Default access are Available to install, Installed by default, Not available, and Required.